Input tokens, one of the levers (kinds of latency change) in `/claude-api latency-optimize`, frames the answer when someone asks if a Claude API prompt could be shorter or cleaner. The answer is given for that person's code and has three parts: what the prompt holds, what could be taken out, and which part of the wait a shorter prompt moves. The third part determines whether trimming is likely to help. Any resulting edit remains a proposal until quality and timing have both been checked.